Staging runs on a Linux host with Docker Compose and production runs on Kubernetes with Helm at a company that makes scheduling software for youth soccer leagues. Its deployment script for the Claude connection pulls the software and starts it immediately, with no check in between. MCP tunnels in Claude Enterprise call for one more step: verify the release of the tunnel stack before deploying it. The order matters, so verification belongs ahead of the deploy, not after it. The developer doesn't need to learn two procedures, because the verification step is the same on Helm and on Docker Compose. One written procedure can cover both staging and production. Identifying what is already installed does differ: `helm list -n mcp-tunnel` shows the chart version for a `helm` install, while Docker Compose uses the image digests in `.env`.